**Q:** My Zoom RTMS stream died with stop reason 24. What is that, and which other codes point to errors or connection trouble?

**A:** Value 24 in `RTMS_STOP_REASON` is `STOP_BC_KEEP_ALIVE_TIMEOUT`, meaning three keep-alive requests (the server's heartbeat pings) were missed. The Zoom plugin's RTMS data types reference in anthropics/knowledge-work-plugins lists these related reasons:

- 10 `STOP_BC_INTERNAL_EXCEPTION`: internal error
- 11 `STOP_BC_CONNECTION_TIMEOUT`: connection timeout
- 12 `STOP_BC_INSTANCE_CONNECTION_INTERRUPTED`: instance/media connection interrupted
- 13 `STOP_BC_SIGNAL_CONNECTION_INTERRUPTED`: signaling issue
- 14 `STOP_BC_DATA_CONNECTION_INTERRUPTED`: data connection issue
- 15 `STOP_BC_SIGNAL_CONNECTION_CLOSED_ABNORMALLY`: abnormal close
- 16 `STOP_BC_DATA_CONNECTION_CLOSED_ABNORMALLY`: abnormal close
- 17 `STOP_BC_EXIT_SIGNAL`: exit signal received
- 18 `STOP_BC_AUTHENTICATION_FAILURE`: authentication failed
- 19 `STOP_BC_AWAIT_RECONNECTION_TIMEOUT`: awaited reconnection timed out